**Decision guide: shrinking a GIF with the slack-gif-creator skill**

This guide covers file-size reduction in slack-gif-creator, the skill in Anthropic's anthropics/skills GitHub repository for making animated Slack GIFs. The Python dependencies are installed first:

```bash
pip install pillow imageio numpy
```

**Has anyone asked for a smaller file?** If not, these methods stay unused. The skill tells Claude to apply its optimization strategies only when asked to reduce the file size, and then to implement a few of them.

**Can the animation lose frames?** Lower the frame rate, for example to 10 FPS instead of 20, or shorten the duration.

**Can it lose colors?** Pass `num_colors=48` instead of 128.

**Can it be physically smaller?** Use 128x128 instead of 480x480. In the skill's Slack requirements, 128x128 is the recommended size for emoji GIFs and 480x480 is the size for message GIFs.

**Should duplicates be removed?** Set `remove_duplicates=True` in `save()`.

**Is it an emoji?** Turn on emoji mode with `optimize_for_emoji=True`, which auto-optimizes.

Those are the five methods. Three of them are arguments to the `save()` method of `GIFBuilder`, the skill's utility in `core.gif_builder` that assembles frames and optimizes them for Slack. Used together on a `GIFBuilder` instance named `builder`, they form what the skill labels maximum optimization for an emoji:

```python
# Maximum optimization for emoji
builder.save(
    'emoji.gif',
    num_colors=48,
    optimize_for_emoji=True,
    remove_duplicates=True
)
```

Frame rate and dimensions do not appear in that call. They are given when the builder is created, as in `GIFBuilder(width=128, height=128, fps=10)`.